**Q: I've worked with FastAPI for years, and I assume the Pyvar Arch API Gateway plugin is a general guide to designing gateways for any project. Is that right?**

No, its notes are written for one codebase. Pyvar Arch API Gateway, a plugin in the Claude marketplace, includes a single skill named `pyvar-arch-api-gateway`. The skill supplies architecture notes for contributors to the pyvar codebase, which is at github.com/fibtecltd/pyvar. According to the plugin's listing, the notes explain how the pyvar API gateway is built. The topics include its FastAPI routers, the conventions its routes follow, and its Pydantic v2 request models. The stated audience is people who contribute to pyvar.